Tobias administers Claude for a clinic group that has enabled HIPAA and turned on the Compliance API. In June he tries to pull a task that a coordinator ran on her work computer in March, and nothing comes back.

The cause is the retrieval window. In organizations that have enabled HIPAA and turned on the Compliance API, Anthropic captures Claude Cowork sessions that run on members' computers so that the organization can retrieve them through that API. What it returns, though, is sessions from the most recent 30 days, and a March session falls well outside that span.

The window can also be narrower. If the organization's retention period is shorter than 30 days, the Compliance API returns sessions from that period instead. Tobias should check his retention period and retrieve what he needs before the shorter of the two limits passes.